**Every email our team sends looks slightly different. Does the Automations.app email plugin only do one-off templates, or can it set shared brand rules?**

It isn't limited to one-off templates. The Email Template Design – Automations.app plugin in the Claude marketplace includes a skill named `email-brand-template-system`, which its listing describes as building a reusable brand email design system. That system has three parts. The first is color and typography tokens, meaning named values for the brand's colors and type. The second is a set of rules for text and images. The third is documented template variants, which are the different versions of a template with their documentation.